`Next`, `Current` and `Err` are the methods of the auto-paginating iterator that `client.Beta.Files.ListAutoPaging` returns in the Anthropic Go SDK. `Next` drives the loop, `Current` yields the file at hand, and `Err` is checked once the loop ends. Every file exposes `ID`, `Filename` and `Downloadable`. Below, the listing is scoped to a Claude Managed Agents (beta) session.

```go
files := client.Beta.Files.ListAutoPaging(ctx, anthropic.BetaFileListParams{
    ScopeID: anthropic.String(session.ID),
    Betas:   []anthropic.AnthropicBeta{anthropic.AnthropicBetaManagedAgents2026_04_01},
})
for files.Next() {
    f := files.Current()
    fmt.Printf("%s %q\n", f.ID, f.Filename)
}
if err := files.Err(); err != nil {
    panic(err)
}
```